A retired mathematician is reading a long repaired proof that still has unfinished steps. He wants to find them quickly and see each one in place.

The math-olympiad skill in `anthropics/claude-plugins-official` handles this in the prompt for its reviser, the agent that fixes a proof after a verifier finds a hole. The prompt includes this instruction:

```
For any step you cannot fully close, mark it inline: [GAP: specific description of what remains]. Gaps in the proof text, not in a separate list — they're greppable and the next reviser knows exactly where to look.
```

Each open step is marked where it occurs, with a specific description of what is left. The prompt gives two reasons: the markers can be found by text search, and the next reviser knows exactly where to look.